# How to handle unexpected write prompts from a symlinked directory in Claude Code

Assume `build/` in your project is a symlink to a folder outside your working directories, and Claude asks to write `build/out.txt`. You are using `acceptEdits` mode or auto mode, the mode in which a classifier reviews actions in your place, and the write doesn't go through on its own. These steps explain the behavior.

1. **Compare the two locations.** The requested path is inside your working directories, but the file it resolves to is not. Claude Code doesn't auto-approve such a write in `acceptEdits` mode. In auto mode, it asks you directly and bypasses the classifier, unless an allow rule approves the write.

2. **Read the prompt.** In auto mode it names the path the write resolves to, so you can confirm the real destination before answering.

3. **Check why an existing allow rule didn't help.** A rule like this one names only the link's side:

   ```text
   Edit(./build/**)
   ```

   For a symlinked path, an allow rule counts only when the requested path and the resolved file both match it, and the resolved file here is outside `build`. Deny rules are triggered more easily, since a match on either path is sufficient.

4. **See whether the link leads to a protected path.** Claude Code defines a set of protected paths and an outcome for writes to them in each permission mode. When a write resolves to a protected path that the requested path doesn't name, that outcome applies. The exception is any case where a protected-path write would be routed to the classifier, because this write prompts you there.